After a single timed pass from a laptop at home, a chess coaching app's new Claude configuration seems to explain moves faster than the baseline, which was timed from the office a week earlier.

That difference doesn't count yet. In an eval hill-climb with a latency goal, where changes are tested against a fixed eval, a delta has to clear four noise rules:

- Interleave the configurations being compared, alternating them instead of timing each in its own block.
- Run three full passes for the configuration being kept and three for the baseline it is compared with.
- Hold the measuring client and path fixed.
- Report an inconclusive result as "can't tell".

The developer reruns both configurations from one machine over one path. If the six passes leave the gap unresolved, the write-up says "can't tell".